Priya's team reaches Claude through Amazon Bedrock and works on Claude Sonnet 4.6. Colleagues on newer models start sessions in a more hands-off permission mode, and she wants to know whether her model can do the same.

The feature is auto mode in Claude Code. Version 2.1.328 (November 19, 2026) added it for Claude Opus 4.6 and Sonnet 4.6 on Amazon Bedrock, Google Cloud's Agent Platform, Microsoft Foundry and Claude apps gateway. From that release, interactive sessions with no permission mode start in auto mode, so Priya only needs the update and no permission mode set.

The same release changed plan mode and Bash prompts for those two models on third-party providers to use and offer auto mode, as on newer models. If her team prefers otherwise, `disableAutoMode` turns both of those off. Running `claude --version` shows which version she has.